# Worked example: uploading, fixing, and rolling back a plugin in Claude Desktop on 3P

Priya uses Claude Desktop on third-party (3P) 20.24353.0, and her administrator hasn't restricted user plugins. She built a plugin containing a skill, a slash command, and a local MCP server. Plugins can also bundle hooks and sub-agents.

**Step 1: upload.** She uploads it on the **Plugins** page. Her organization didn't provide this plugin and it may run code on her device, so Claude Desktop asks whether to continue. The same question returns if she turns the plugin off and later turns it on. It doesn't appear when a session starts, when a plugin updates, or while the plugin is already on.

**Step 2: a missing file.** One file in her plugin was a symbolic link. Since 20.10192.0, Claude Desktop omits symbolic links from uploaded plugins and skills. She swaps the link for the real file and uploads again.

**Step 3: use.** The plugin now loads in her tasks, chats, scheduled tasks, and Code sessions. Had her organization shipped a plugin with an identical name, hers would not load where that one does. A colleague whose plugin, uploaded with an earlier app version, loads in a single tab fixes that by uploading it again.

**Step 4: undo a bad edit.** Her next save breaks the skill. In 20.10192.0 or later, every save of a skill or uploaded plugin keeps the replaced version on the device. She opens the plugin's **Files** tab and uses **Roll back**. Up to 20 earlier versions are kept for each skill or plugin, fewer if they occupy more than 1 GB (200 MB before 20.24353.0).

**Step 5: delete.** When she deletes the plugin, its earlier versions are deleted with it.